A grant writer at a small nonprofit kept pasting budget tables and past proposals into Claude, and the drafts still missed details that lived in files she had forgotten to copy over. Anthropic's November 12, 2026 article "Using Claude Opus 5.5 as your daily driver for knowledge work" points to connectors, which link Claude to a person's work files and systems. The article calls connecting them one of the most useful steps for getting output that fits one's work. With connectors in place, Claude can go get what a task needs instead of working only from pasted text. Her organization is on a Team plan, so she cannot start on her own: on Team and Enterprise plans, an owner has to turn a connector on before members can use it.